For a workload to receive federated tokens with organization-wide admin scope on Claude Platform, the service account behind those tokens has to hold the admin role itself. An interactive token or the Console can grant that role, while a federated token cannot. In Workload Identity Federation (WIF) terms, a federation rule, which binds an issuer to a service account, must point at an account with `organization_role` set to `admin` whenever the rule uses `oauth_scope: org:admin`.